**Timeline: how Kostiantyn Vlasenko built Respiro**

Respiro is an iOS stress management app built with Claude Code. The stages below follow Anthropic's May 1, 2026 profile of its founder.

**The idea.** Kostiantyn Vlasenko was on vacation in the mountains of western Ukraine when the concept took shape. His complaint was that existing apps could send a scheduled reminder, such as a prompt for deep breathing at 10:00 PM, but did not understand when he was actually stressed.

**February 2026.** Vlasenko decided to build a project for the Built With Opus 4.6 Claude Code Hackathon. He was a Kyiv-based project manager at Mythical Games with a decade of experience, and until then he had never shipped a line of code. He worked with Claude Code, without a team and without programming experience.

**The rewrite.** The initial MVP (minimum viable product) was based on React Native. It became problematic because Vlasenko had no Android phone to test on, so he used Claude Code to rewrite the app in Swift from scratch. The rewrite took a few hours.

**Just under six weeks in.** This was the time, by Vlasenko's count, between the initial idea and a full-featured, App Store-ready version.

**May 1, 2026.** Respiro was live on the Apple App Store with hundreds of users. Its architecture involved 15+ specialized subagents that Vlasenko built and orchestrated himself.

**In progress on that date.** Vlasenko was building voice-guided practices and motion exercises into the next release. He worked from a roadmap that Claude helped him write, and he logged seven or eight hours of coding sessions after finishing his regular workday.